**Retrieving one session thread in the Claude API**

Fetching one particular thread, rather than listing all the threads of a session, takes two identifiers in the Claude API's beta sessions API: the session's ID and the thread's ID. Both go in the URL path of a GET request, the session first and the thread second:

```http
GET /v1/sessions/{session_id}/threads/{thread_id}
```

This call is named Get Session Thread.